Two questions settle how an application should adopt `httpx2`, the maintained `httpx` fork underneath the `anthropic` Python SDK 1.x. Do clients, transports or exception types cross between the SDK and the rest of the application's `httpx` code? Does the application rely on tools that patch `httpx`, like APM tracing or HTTP mocks? A yes to either favors making `import httpx` resolve to the fork process-wide over changing imports in individual files. The function for that is `httpx2.alias_httpx()`, run at the top of the entry point and used only in applications.